Mechanics at a car-repair chain ask a Claude agent to help diagnose faults. Often a fresh sensor log comes off the vehicle only after the conversation is under way, and the app currently starts over with a new conversation to include it.

Restarting isn't needed. A Claude Managed Agents session that is already open can take another uploaded file as a resource. In the Anthropic Go SDK, the log is first uploaded with `client.Beta.Files.Upload`, which gives `file`. Then `client.Beta.Sessions.Resources.Add` attaches it, taking the session ID as an argument and the file ID nested inside the params.

```go
resource, err := client.Beta.Sessions.Resources.Add(ctx, session.ID, anthropic.BetaSessionResourceAddParams{
    BetaManagedAgentsFileResourceParams: anthropic.BetaManagedAgentsFileResourceParams{
        FileID: file.ID,
    },
})
if err != nil {
    panic(err)
}
fmt.Println(resource.ID)
```

The two return values are the new resource and an error.